**Is one default header enough in `@anthropic-ai/sdk` 1.0.0?**

*Hi! Our reverse proxy authenticates on `X-Api-Key`. I guess `defaultHeaders: { "X-Api-Key": apiKey }` overrides whatever the SDK does and I'm finished?*

Almost. The Anthropic TypeScript SDK v1 (API version `2026-10-21`) sends `apiKey` as `Authorization: Bearer <key>`, and adding another header doesn't switch that off. Put `Authorization: null` next to it so that the key leaves only in `X-Api-Key`:

```typescript
const client = new Anthropic({
  apiKey,
  defaultHeaders: { "X-Api-Key": apiKey, Authorization: null }
});
```

One exception matters if you use the environment work poller or worker. They are given their own key, so they leave the `X-Api-Key` and `Authorization` default headers out of their own requests.